# Reading a thread's history in Claude Managed Agents on Amazon Bedrock

In the beta API for Claude Managed Agents on Amazon Bedrock, a thread belongs to a session, and each thread has events. The List Session Thread Events endpoint returns those events for one thread at a time:

```
GET /anthropic/v1/sessions/{session_id}/threads/{thread_id}/events
```

Two string path parameters locate the thread. The first, `session_id`, is the unique identifier of the session that owns the thread. The second, `thread_id`, picks the thread whose events you want. Because the URL names exactly one thread, an application that needs the events of three threads makes a separate request for each of them.

A successful response carries the events in a field named `data`. It is an array of `BetaManagedAgentsBedrockSessionEvent` objects, and the sort key is each event's `processed_at` value. Every object in the array is one event, and a sample event shows a `type` field with the value `user.message`.

Tool results need particular care. When a built-in tool is called, its result does not always appear under one event type. It can be recorded as a `user.tool_result` event or as an `agent.tool_result` event, and a client has to handle both. A program that looks only for `agent.tool_result` can miss results that were recorded under the `user.` prefix, and a program that looks only for `user.tool_result` has the opposite gap. A transcript viewer built on this Amazon Bedrock endpoint should therefore route the two types to the same display logic.